**Where character-based chunking fits**

Character-based chunking cuts text into pieces of approximately equal character count for a RAG (Retrieval Augmented Generation) pipeline, such as one that uses Claude on Google Cloud's Vertex AI. Two situations favor it over other chunking strategies. For code or technical content, it is the most reliable option. For documents whose formats are unknown, it is the safest bet.